**Self-check: five changes, and which one the Claude API tolerates**

Claude models with preserved thinking, such as Claude Opus 5.6 and Claude Sonnet 5.6, run a prefix check. Changing the system prompt, the tools or an earlier message can invalidate the thinking that follows it, and the request can then get a 400 error. Decide whether each change below is safe before reading its answer.

**1. A file's signed URL expires, and you send a newly signed URL for the same file.**
Safe. The API fetches the file and compares the bytes it got, so a different address for identical content is fine.

**2. Your code cuts the first twenty turns and keeps the last four with their thinking.**
Unsafe. The kept thinking followed messages that are no longer in the request, so it fails the check.

**3. A library lifts a `role: "system"` message out of `messages` and merges it into the top-level `system` parameter.**
Unsafe. The move invalidates the thinking already in the conversation. The message belongs where the caller put it.

**4. A proxy removes thinking blocks with empty text from responses.**
Unsafe. Such a block is complete, because its `signature` holds the encrypted reasoning, and the caller has to send it back with the rest of the turn. The proxy should return these blocks, and the `input_transformations` array too.

**5. A gateway strips the `thinking-binding-controls-2026-08-01` beta header but forwards `thinking.block_binding`.**
Unsafe. The setting without its beta header earns that request a 400 error.